CodeRabbit bases its routing among Claude model tiers on evaluation results, according to David Loker, its VP of AI. "If Haiku does as well as Sonnet on a given task, we use Haiku," he said in Anthropic's May 27, 2026 article. When the company's evaluation harness shows that plan quality improves with more room for Opus, the team gives Opus more room. He summed up the approach in three words: "We don't guess."